An oncology trial manager knows from experience that some patients will quit, some will switch to the other treatment group, and some visits will leave gaps in the records. She also expects the team to look at results partway through. Her question is whether the study plan must account for any of this when it states how many patients to enroll.

It must, according to Section 9.2 of `FDA-Clinical-Protocol-Template.md`, part of the clinical-trial-protocol skill in Anthropic's anthropics/healthcare repository. The sample size determination has to state the anticipated impact on study power of dropout rates, withdrawal, cross-over to other study arms, missing data and similar losses, with cross-references to Sections 9.4.2 and 9.4.3. Where interim analyses are planned, it also has to give the method for adjusting the calculations for them, a topic covered in Section 9.4.6, Planned Interim Analyses.